**Why replaced storage stays in service under EFS**

Enterprise Frontier Safeguards (EFS) stores retained prompts and responses in a Cloud Storage bucket protected by an encryption key. On Claude Models on Google Cloud (Google managed), where EFS is in beta, a platform that serves Claude to end customers may eventually swap either one. Saving a replacement does not end the life of the original, because Anthropic still needs the old key or bucket for the data already stored.

The bucket procedure reflects this. The platform first answers any open Safety Cases in the bucket (the reports filed when automated review finds possible misuse) and waits for them to close. It then extends `main.tf` with a second module block and a second output under new names, and runs the Terraform commands again. Third, it configures notifications for the new bucket. Last, it signs in as an admin and saves the new bucket. The old bucket is kept working until it expires.

A key takes fewer steps: the platform creates another key and saves it in the same manner. The obligation is identical, and the previous key must continue working until it expires.

The principle also covers storage that the platform does not hold. An end customer can hold its own key and bucket, set on its user profile through the data controls API, which is in beta. There the platform may replace a key or bucket, remove it, or turn it off. None of these three actions permits the holder to switch the resource off in Google Cloud, and the holder has to keep it working for the stored data.